**Get Bundle Plugins and the three kinds of leftover entry**

Get Bundle Plugins, a read in the beta Claude Tag API for Claude Enterprise organizations, shows the contents of a Bundle's plugin list without saying which plugins load. Three kinds of leftover entry can appear in it:

* Plugins hidden from members after being added.
* Plugins that quit loading because they were deleted, withheld by content scanning, or hidden along with their marketplace.
* Entries saved through claude.ai that aren't plugin IDs.

An Update Bundle Plugins request may include all of these exactly as they were read.